An engineering manager at a travel booking firm has to explain to his director why small bugs take so much of the team's week. He wants a plain account of where the hours go.

Anthropic's article "Fix software bugs faster with Claude" (October 28, 2025) describes four conventional debugging methods that he can use as a framework:

1. Parsing logs and stack traces.
2. Reproducing the issue locally.
3. Adding instrumentation, meaning extra logging and observability, and then redeploying.
4. Reviewing recent code changes.

The article says these methods work but are slow. Each step requires deep context about the system, plus correlation work, such as matching error messages across services. According to Anthropic, that combination can stretch a 20-minute fix into a 3-hour investigation.